**When to record a connection's ID**

The code exchange is the only token response that tells an app the ID of a customer's billing connection in Claude Platform OAuth, which is in beta. Later refreshes of a `billing:attribution` connection return new tokens without repeating that ID. An app that plans to end the connection by its ID at the revocation endpoint can save the value, for example `ocon_01HV9Z`, from the `connection_id` field of the `authorization_code` response.